**Design note: passing Claude Files API IDs through a PHP job queue**

The application accepts a text document now and summarizes it later in a background worker. Both processes use the Anthropic PHP SDK (0.43.0 or later) and the Claude Files API, which stores an upload and returns an ID for use in messages.

*Producer.* The document is uploaded from disk, and only `$file->id` goes on the queue. The handle passes through `FileParam::fromResource()`, because `file:` accepts a `FileParam` or a string and raises a `TypeError` for an unwrapped `fopen()` handle.

```php
use Anthropic\Core\FileParam;

$file = $client->files->upload(
    file: FileParam::fromResource(fopen('upload_me.txt', 'r'), contentType: 'text/plain'),
);
$fileId = $file->id;
```

*Worker.* The queued ID goes into a `document` content block whose source type is `file`, under a key spelled `fileID`. The instruction sits beside it as a `text` block.

```php
$message = $client->messages->create(
    model: 'claude-opus-5-6',
    maxTokens: 1024,
    messages: [['role' => 'user', 'content' => [
        ['type' => 'document', 'source' => ['type' => 'file', 'fileID' => $fileId]],
        ['type' => 'text', 'text' => 'Summarize this document.'],
    ]]],
);
```

*Timing constraint.* The producer above sets no expiry. If it later adds `expiresInSeconds`, the value has to outlast the longest queue delay, retries included, because a message that points to an expired file fails. The clock starts at the upload, so waiting time in the queue counts against it. The value is a whole number of seconds between 3,600 (1 hour) and 7,776,000 (90 days), and the worker cannot extend it afterward. The setting is also not a guaranteed-deletion control.